# What lowering the effort level buys on Claude models

Effort is a per-request setting on the Claude Platform, with levels such as `low`, `medium`, and `high`, that exchanges cost for intelligence. Anthropic's measurements show its influence on architecture, time, model choice, and token volume.

**Architecture.** DeepWideSearch has 220 questions in 15 domains, and each one pairs many-row collection with multi-hop retrieval. Over 3 runs per configuration, Claude Fable 5 at `low` equaled an orchestrator, a lead model that hands work to a second model, using a Claude Sonnet 5 worker. The `low` setting was 29% cheaper.

**Time.** In those runs a problem took Fable 5 7.9 minutes at its default effort and 4.5 minutes at `low`.

**Model choice.** On Anthropic's 478-problem subset of the SWE-bench Pro coding benchmark, whose scores are not comparable to the public leaderboard, Claude Opus 5 at its default cost more per solved task than Claude Opus 4.8. Dropped to `low` (one run), Opus 5 still scored above Opus 4.8's default, and each solved task cost about 30% of what Opus 4.8 spent.

**Token volume.** On the same subset, effort decided whether Claude Opus 5.5 did more or less work than Claude Sonnet 5.5 at Sonnet's default, `high`. At `low`, Opus 5.5 produced a little over half as many output tokens and made a little over a third as many cache reads, which are input tokens served from the prompt cache. At its own default, `medium`, Opus 5.5 did slightly more work per task than Sonnet 5.5. It solved about 5 percentage points more and cost about twice as much.

A comparison between two Claude models therefore has to name the effort level on each side.